**What a Python program needs before submitting Claude message batches**

Sending batches of requests to Claude from Python takes an installed SDK, a client object, a model ID for the requests, and a way to pause between status checks. The Claude Cookbook's October 8, 2024 tutorial on the Message Batches API covers each one. Running `pip install anthropic` provides the SDK, `import time` supplies the pauses, `MODEL_NAME` holds `"claude-sonnet-5-5"`, and the client comes from calling `anthropic.Anthropic()`.

```python
# after: pip install anthropic
import time
import anthropic

client = anthropic.Anthropic()
MODEL_NAME = "claude-sonnet-5-5"
```